Mei has a month before her qualifying exam and a flat list of papers with no order to it. She wants a schedule that says what to read now and what can wait.

Claude, connected to PubMed, can turn a search into a phased reading plan. Claude Academy's example on the gut-brain axis and mood disorders shows one result. Claude curated 42 PubMed papers: 12 systematic reviews, 18 RCTs (randomized controlled trials) and 12 mechanistic studies. It arranged them in three phases. Foundation Papers (Week 1) held the high-impact systematic reviews and meta-analyses. Mechanism & Evidence (Weeks 2-3) held the mechanistic studies and the strongest clinical trials. Gap Analysis (Week 4) covered emerging research and contradictory findings. Those numbers describe that example only. Mei gives Claude her own question and asks for a reading guide that prioritizes what to read first.